An open-source maintainer validating a vulnerability, a bug bounty hunter triaging findings, and a security team analyzing malware with Claude all fit the same tier of Anthropic's Cyber Verification Program (CVP). That tier also serves individual researchers, critical infrastructure operators, and other employees who regularly do security work, and its scope extends to security operations, incident response, and detection engineering. Its name is Defense Access.